**Should the custom connector point at the internal address, `http://tickets-mcp.example.corp:8080`? That's what's in our tunnel route.**

That address stays in the route. In Claude Enterprise, the connector URL for a tunneled MCP server is built from three parts: the route name, the tunnel domain from the tunnel's page, and the path the server listens on. With a route named `tickets`, a tunnel domain of `abc123.tunnel.anthropic.com`, and a server path of `/mcp`, the URL is:

```
https://tickets.abc123.tunnel.anthropic.com/mcp
```

Note where the path went. The route's internal URL has the form `scheme://host:port` and can't carry a path, so `/mcp` appears only in the connector URL.